**I read `expiry: expires_in` as "the server only looks at the `expires_in` field." Is that how self-hosted Claude Managed Agents treats exchanged gateway tokens?**

The name undersells it. With the default, `inference.credentials.exchange.expiry: expires_in`, the server considers two things, the token response's `expires_in` and the token's own `exp` claim, and takes whichever comes earlier. If the response says 3600 seconds but `exp` is 15 minutes away, the lifetime is 15 minutes.

The other value, `jwt_exp`, is the one that uses a single input: the `exp` claim alone. You can also set this through `CMA_INFERENCE__CREDENTIALS__EXCHANGE__EXPIRY`. It applies only to a model gateway with `inference.credentials.supplier: oauth_exchange` and a configured token exchange.